**Where IAM actions apply in the Claude Console on Claude Platform on AWS**

Managing uploaded files, Agent Skills, or batch jobs in the Claude Console is subject to IAM action checks on Claude Platform on AWS. So is work on Claude Managed Agents resources (sessions, environments, credential vaults, memory stores, webhooks, agent definitions), on encryption keys, and on workspaces. Two parts are exceptions: spend limits within **Workspaces**, and session analytics in an agent's **Observability** tab. IAM actions cover the rest because those pages send their reads and writes through the AWS gateway.